**When does a crawler-restricted site get caught?**

Some sites are ones that Anthropic's crawler is not allowed to access. Claude Managed Agents (beta header `managed-agents-2026-04-01`) refuses such a site as a permitted host for its web tools, and it does so on the requests that validate web tool settings. Those requests are creating an agent, updating an agent, and creating or updating a session, the last two only when the request supplies `tools`. The crawler check concerns domains placed in `allowed_domains` on `web_search` or `web_fetch`.